Three years (3Y) is the default window for historical series on the macro and rates dashboard in the LSEG Financial Analytics Plugin; a user can choose another timeframe, such as 5Y. Naming specific indicators of interest is likewise optional. Only the country, for example US, DE, GB, JP or CH, must be supplied. These are the inputs of the plugin's `/macro-rates` command, whose arguments take the form `<country e.g. US> [timeframe e.g. 5Y]`.